**Did something change recently in how Claude's enterprise analytics counts sessions? I run IT for our org and heard a rumor.**

Yes. On Nov 20, 2026, Anthropic announced in the Claude changelog that the Claude Enterprise Analytics API changed how it counts sessions for chats in Chat and Cowork unified. The entry is titled "Claude Enterprise Analytics API changes session counting," it concerns Enterprise accounts, and it is aimed at IT and admins. A chat now counts as a session on each UTC day that Claude successfully runs a Bash command or creates or edits a file in that chat. Anthropic described the change as rolling out gradually, so it does not reach every chat at once.